# A conversation about warning members before they hit their cap

Two administrators of a Claude Enterprise organization are planning an early-warning script.

**Ines:** I want to know who is about to be blocked by their spend limit. Can the Spend Limits API just return everyone above 80 percent?

**Tomas:** No, there's no server-side filter for that ratio. We divide `period_to_date_spend` by `amount` ourselves and flag anything at or above the threshold we pick. Both values are in the rows from `GET /v1/organizations/spend_limits/effective`, where `amount` is the cap.

**Ines:** Then we fetch caps for the entire company?

**Tomas:** Narrow it first. The cost endpoint of the Usage and Cost Analytics API reports organization spend across a date range and can group it by member. Pull month-to-date spend there, take the top spenders or everyone over a dollar threshold, and request their effective caps in batches.

**Ines:** What if a cap is zero? The division breaks.

**Tomas:** Only divide when the cap is positive. A `"0"` cap means included usage only, and we count that member as already at the limit. A `null` cap means unlimited, so there's nothing to approach.

**Ines:** And once someone is flagged?

**Tomas:** We have three options: raise the cap with `POST /v1/organizations/spend_limits`, approve their pending increase request if they have one, or contact them.

**Ines:** Do we need two keys?

**Tomas:** One Enterprise Admin API key is enough if it has the scopes for everything we call. The cost endpoint needs `read:analytics`, on top of `read:spend_limits` for the `GET` calls and `write:spend_limits` for the `POST` calls. The primary owner selects them when creating the key.